Code can check a Claude Platform organization's current rate limits, check those of its workspaces, and set the workspace ones without going through the Claude Console. A stored value may differ from the effective one: when a workspace limit is set above the organization's, it is saved, yet enforcement uses whichever number is lower. This reading and setting is done with the Rate Limits API.